**Q: Infor Industry AI for Claude: which jobs does it cover?**

The plugin covers work for three roles in Infor M3. Buyers get a morning view and an impact analysis for delayed purchase orders (POs). Production planners get their at-risk manufacturing orders along with fixes. Customer service reps get handling of rush orders. The plugin's Claude marketplace listing sums this up as "the buyer's morning view and delayed-PO impact analysis, the planner's at-risk manufacturing orders with fixes, and the rep's rush orders." It adds that all of this runs on live M3 data, that every change sits behind an explicit yes, and that the M3 connector (M3 BE MCP) is required.